Staff at a cancer center will be handling a chemotherapy agent in an upcoming trial, and the occupational safety officer wants to see how the study plan protects them, including what happens if a vial breaks. Handling precautions in protocol Section 6.3, as laid out by Anthropic's clinical-trial-protocol skill in the anthropics/healthcare repository, address this in four parts that Claude drafts. Cytotoxic precautions, included if applicable, refer to NIOSH guidelines, closed-system transfer devices, double gloves and a gown. Biohazard considerations cover bloodborne pathogens and the handling of infectious material. Spill management, which answers the broken-vial question, covers spill kit availability, cleanup procedures and reporting. Personnel training sets the training requirements for handling the product. The skill gives this part a target of 30 lines, and its output is a preliminary protocol that needs professional consultation.